`/email-sequence` is the command that triggers the email-sequence skill in the Marketing plugin, which Anthropic publishes in its knowledge-work-plugins GitHub repository. The skill's front matter gives the argument hint for the command:

```yaml
name: email-sequence
argument-hint: "[sequence type]"
```

Typing the command is only one way in. The skill is also triggered when a user asks to create, design, build or draft an email sequence, a drip campaign, a nurture flow or an onboarding series.